You get to review what will be added to Claude Desktop before an import from Claude for Government Web (the web app) runs. That review comes after you click **Continue** and before you click **Import**, which may need a few minutes to complete. To reach it once you're signed in to the web app from the import dialog, confirm that the displayed email is your work address and wait for the download started by **Fetch export**.